**The ip-legal plugin in Claude for Legal**

Claude for Legal is Anthropic's GitHub repository (anthropics/claude-for-legal) of agents, skills and data connectors for legal work. Its ip-legal plugin covers intellectual property (IP) practice. Every output is a draft for attorney review and is not legal advice.

Three commands screen something at an early stage. `/ip-legal:clearance` makes a first pass at trademark clearance, consisting of a knockout check plus similar marks. `/ip-legal:fto-triage` performs freedom-to-operate (FTO) triage, and Anthropic states that the result is not an FTO opinion. `/ip-legal:invention-intake` gives an invention disclosure a first-pass screen for novelty, obviousness, §101 and bar dates.

Disputes have their own commands. `/ip-legal:infringement-triage` triages infringement across all four IP rights. `/ip-legal:cease-desist` works in both directions, drafting a cease-and-desist (C&D) letter or triaging one that has been received. `/ip-legal:takedown` serves three purposes under the Digital Millennium Copyright Act (DMCA): a notice, response triage, or a §512(g) counter-notice.

For contracts and licenses, `/ip-legal:ip-clause-review` examines IP clauses such as assignment, license and warranties, while `/ip-legal:oss-review` checks compliance with open source licenses.

Deadlines are covered twice. `/ip-legal:portfolio` is the command for tracking IP portfolio deadlines and renewals. The ip-renewal-watcher agent has no slash command and runs on a schedule, producing a weekly report of IP portfolio deadlines.